**Clinical Trial Forecast: purpose and structure**

Clinical Trial Forecast is a skill published in Anthropic's life-sciences repository on GitHub (anthropics/life-sciences). In that repository, a skill is a domain-specific workflow that extends Claude's expertise. This one runs in Claude Science and estimates the probability that a registered clinical trial meets its goal.

The user supplies three things: the trial's NCT id (its ClinicalTrials.gov identifier), a question and a folder of source files. Claude returns three things: a probability of success, a cited report and the simulation model behind the number.

The work is divided into five phases. Separate sub-agents, which are helper agents, carry out each step, so that no agent checks its own work.

1. **Registry.** Related trials from the user's records are ranked.
2. **Trial cards.** Each key trial receives a fact card written from a 24-item checklist, and a second agent checks the numbers.
3. **Research.** Questions are answered from the user's files, and the key numbers are re-derived.
4. **Model.** A Monte Carlo simulation is built, and a critic reviews it.
5. **Report.** The report is written, and then each headline claim is checked and corrected.

Checking appears at several points in this sequence. A second agent goes over the numbers on the trial cards in phase 2, phase 3 re-derives the key numbers, a critic examines the simulation in phase 4, and phase 5 ends with the headline claims being checked and corrected.